**A reviewer flagged some extracted business rules as wrong or needing discussion. How does `modernize-transform` handle those?**

The Code Modernization plugin's `modernize-transform` command has Claude read the module's source, the rules in `BUSINESS_RULES.md` that reference it, and any verdicts on those rules in `analysis/$system/RULE_REVIEWS.json`. A rule marked `wrong` is not pinned as the oracle, meaning the tests do not treat it as the correct behavior. Claude uses the reviewer's note to learn what is right, and asks if the note does not say. A P0 rule marked `discuss` is an open question that must be settled at the plan gate, the point where you approve the plan, before any code is written.